**Four absences in the Rate Limits API and what each one means**

Several mistakes with Claude Platform's Rate Limits API come from misreading something that isn't there. An *override* below is a limit value stored on a workspace; an *inherited* value is the organization's limit, applied because the workspace stores none.

**Misreading 1: "The batch group isn't in this workspace's `data`, so batches are uncapped here."**
By default, `/v1/organizations/workspaces/{workspace_id}/rate_limits` lists overrides and nothing else. A missing group has no override of any kind, and the organization-level limits for that group govern the workspace. It is not unlimited.

**Misreading 2: "The group is listed without `output_tokens_per_minute`, so output has no ceiling."**
Inheritance also works limiter by limiter. When a group's `limits[]` contains only `requests_per_minute` and `input_tokens_per_minute`, those two are overridden and the output token limit is the organization's. Adding `include_inherited=true` to the request brings the inherited values into the response alongside the overrides.

**Misreading 3: "List Workspaces returned every workspace we have."**
The default workspace is left out unless the List Workspaces request passes `include_default=true`. A script that gathers IDs without that flag skips it. IDs are also visible in the Claude Console at `platform.claude.com/settings/workspaces`.

**Misreading 4: "A model with no match gives an empty list."**
On the organization endpoint, `/v1/organizations/rate_limits`, a `model` query value that belongs to no rate limit group produces a 404 error. Any model the organization can access does match a group, so code that filters by `model` should handle the 404 and then check the string and the organization's access.